# Keeping Claude Desktop restrictions beside a Claude Code policy

An organization that deploys its own Claude Code managed settings can lose Claude Desktop's managed policy, such as the sandbox, because Code sessions in Claude Desktop on third-party (3P) ignore that policy by default once such settings exist. To have both apply, with Claude Desktop's values layered underneath, the administrator adds one key to the Claude Code managed settings, for example in `managed-settings.json`:

```json
{
  "parentSettingsBehavior": "merge"
}
```

Claude Desktop on 3P already includes the needed version, Claude Code v2.1.133 or later. Output from a `policyHelper` is an exception and is never combined with Claude Desktop's values.